**Which files do I open when auditing an eval for a Claude-powered feature? The repo has docs, scripts, config and a data folder.**

Open the scripts, the config and the data folder. For every check in the audit, look at the eval's actual code, config and data, and don't settle the question from its README. If you want to know how scoring works, read the grader code. If you want to know how a run is set up, read the config that the runner loads. If you want to know what's being asked, load the cases. The README is a description of the eval, while the numbers you're about to rely on come from what actually executes.